Something in Kwame's recruiting platform is calling Zoom unexpectedly, and he cannot tell which requests leave his server or what comes back. Adding a print statement beside every call would take all afternoon.

For debugging Zoom API calls, the testing and development guide in the Zoom plugin (partner-built for Claude, in Anthropic's knowledge-work-plugins repository) suggests logging all requests with axios interceptors, functions that run on each request or response:

```javascript
const axios = require('axios');

axios.interceptors.request.use(config => {
  console.log(`-> ${config.method.toUpperCase()} ${config.url}`);
  return config;
});

axios.interceptors.response.use(
  response => {
    console.log(`<- ${response.status} ${response.config.url}`);
    return response;
  },
  error => {
    console.error(`<- ${error.response?.status} ${error.config?.url}`);
    console.error('Error:', error.response?.data);
    throw error;
  }
);
```

The request interceptor logs the uppercased HTTP method and URL, then returns the config. The response interceptor logs each response's status and URL, giving Kwame a running trace.